The sandbox in Claude Tag, Claude working in Slack, is the ephemeral working environment in which every session runs. Inside it Claude can read documents, run code, build charts, and open pull requests. It runs the same engine that powers Claude Code on the web, Anthropic's agent for writing and running code, which is why a session's results are working artifacts rather than chat.